**Here's my worry about letting an agent buy domains on its own: a call fails, the agent tries again, and I get billed twice. Does the Porkbun MCP server deal with that?**

According to its listing in the Claude marketplace, it does. The listing describes the Porkbun MCP server as "Built for autonomous use" and says that its "write tools attach an Idempotency-Key so retries never double-charge." Write tools are the ones that make changes, as opposed to the ones that only look things up. The Idempotency-Key is attached by those tools, so by the listing's account an agent that repeats a paid request such as a registration or a renewal does not cause a second charge. This assurance is the listing's own claim about the official Porkbun server, and it is stated for write tools.